**A glossary the agent should consult but never edit**

A team keeps its product glossary in a memory store, the beta mechanism in Claude Managed Agents for text that lasts beyond one session. Agents look terms up in it, and none of them has a reason to rewrite it. The store's mount can be made to refuse writes, a restriction applied by the filesystem rather than left to the agent's judgment. It has to be requested, since the default mode, `read_write`, permits changes. The setting is the `access` field on the store's entry in the session's `resources` array, and the value for this job is `read_only`.